**Saving an agent on our self-hosted Claude Managed Agents server fails with `model is not supported`. The model is brand new. What does the error mean?**

With `inference.provider` set to `anthropic` (the Claude API) or `bedrock` (Amazon Bedrock), that error means the server hasn't found the model. Under those providers, the server normally discovers a model newer than its release in the provider's model list. Check two causes.

First, the server might be unable to read the model list. On `bedrock`, look at the list permissions and `inference.list_models`. On `anthropic`, a gateway in `ANTHROPIC_BASE_URL` might not serve the list.

Second, Amazon Bedrock might list the model under another ID, in which case you map the model ID. Any settings change needs a restart of your servers.